When a calculation is complicated, or when something important depends on the number being correct, the answer needs an independent check. Two routes serve for that check: running the problem through software built specifically for mathematics, or confirming it manually. Anthropic gives this guidance for math done with Claude. Handling equations and computing results are within Claude's abilities, but for complex or mission-critical work its output should be confirmed by one of those two methods.